A contest grader faces a solution that settles a hard problem in a single line. Nothing in it looks wrong, yet the brevity makes him uneasy, and he wants a concrete test before awarding marks.

The math-olympiad plugin, part of anthropics/claude-plugins-official, lists such a test as Pattern 40, "One-line-proof-too-clean", in its `verifier_patterns.md` reference. The file says to run it on any proof that feels too short.

The check has two parts. First, the verifier extracts the proof's key step as a lemma in full generality, not specialized to the objects at hand. Second, the verifier tries a 2×2 counterexample to that general lemma. If the grader finds one, the step as stated is false in general, and the one-line argument was relying on a false lemma even if its conclusion turns out to hold.